**Looking after software that is already live**

The ticketing platform that Gideon's team runs for regional theaters launched two years ago. New features are rare now. His days go to bug reports, to a sprawling module that everyone agrees needs restructuring, and to questions about how the system is holding up. He doubts that a coding assistant matters once the building is done.

Claude Code, a coding agent that reads a repository, edits files, and runs commands, is meant for this period too. The last of its five lifecycle stages is called Support and scale, and there it helps debug errors, carry out large-scale refactors, and monitor usage and performance. Gideon can paste a stack trace or log output into Claude Code to trace a bug, ask it to refactor the sprawling module, and get its help monitoring usage and performance.